A publishing house uses PingFederate for staff logins. Its administrator, Helen, registered a public client for Claude Desktop on 3P without enabling the Refresh Token grant type, and PingFederate rejects a scope that the app asks for at sign-in.

The scope is `offline_access`. Claude Desktop on 3P requests it during Workforce Identity sign-in to Google Cloud's Agent Platform (formerly Vertex AI) so that the identity provider (IdP) returns a refresh token. When an IdP rejects `offline_access` on this client, the administrator sets the `omitOfflineAccess` field of `inferenceVertexWorkforceOidc` to `true` in the managed configuration.

The fix has a cost that Helen should tell her editors about. Without a refresh token the app cannot refresh silently, so users are prompted to sign in again each time the IdP's ID token expires, typically about once an hour.